# `/recap`, `/rewind`, or `/compact`: questions and answers for Claude Code users

These three commands treat the message history differently, and that determines what happens to the cached prefix, the unchanged start of a request that the API reuses rather than reprocesses.

**I only want a summary to read. Which command fits?**
Use `/recap`. It generates a summary for display in the terminal and appends it as command output. Your history is not replaced, so the cached prefix remains valid.

**How is `/compact` different?**
Compaction swaps the message history for a summary. The next request has a new, shorter history that shares no prefix with the old one, so the conversation's cache is rebuilt.

**I want to abandon the last several turns. What should I run?**
Run `/rewind`, which cuts the conversation back to an earlier turn. The remaining history is the same content the cache was built from at that point, and the system prompt and project context are unchanged, so the next request hits the earlier entry.

**What if that turn is older than the cache's time to live (TTL)?**
The entry is still warm, because each turn since then read through that same prefix.

**Does restoring file checkpoints during a rewind cost extra?**
No. It has no separate effect on the cache.

**I resumed a conversation with new `--append-system-prompt` text and nothing changed. Why?**
By default, a resumed conversation keeps its original system prompt, both in this case and after a Claude Code upgrade. The new prompt takes effect once the conversation is compacted or in a new conversation. Some cases involving system prompt flags rebuild the prompt on every request instead.